For an eDiscovery tool, `read:compliance_user_data` is the scope to select on a Compliance Access Key, the Claude Enterprise credential for the Compliance API. It lets the tool read chats and files. If the tool never deletes, leave off `delete:compliance_user_data`. The read scope is already broad: the key can read every chat, file, project, and session transcript in every organization it covers, including content that the primary owner has not seen.